Each time a Claude cost search moves to another model or another top-level effort level, it should expect no help from the prompt cache built by the previous probe. A different model has its own cache, and a different top-level effort changes how the prompt is rendered. The recorded cost consequently runs above what production will pay, with the gap set by the cache rate. Such readings are called cache-cold, and the remedy is to warm every cell or else label the numbers as cold.